ADITUS Evo, an MCP connector that links AI assistants with the ADITUS Evo event platform, is described in its Claude marketplace listing as turning complex event data into actionable insights. The same listing calls it "Designed for speed, precision, and scalability" and says that users can explore data, automate workflows and make informed decisions with it through simple conversational interactions. These are the listing's own claims about the product.